Nadia's script pulls the vendor and total out of scanned invoice text. Her prompt begs Claude to "reply with JSON only", and a regular expression then trims away whatever surrounds the braces. She would rather state the shape she wants in a form that a program can define.

Structured outputs in the Claude Messages API (`POST /v1/messages`) fit this need. The optional `output_config.format` field is a schema that specifies Claude's output format in responses. It is an object with `type` set to `"json_schema"` and a `schema` field that holds the JSON schema of the desired format:

```json
{
  "output_config": {
    "format": {
      "type": "json_schema",
      "schema": {
        "type": "object",
        "properties": {
          "vendor": {"type": "string"},
          "total": {"type": "string"}
        },
        "required": ["vendor", "total"]
      }
    }
  }
}
```

Note the nesting: `format` sits inside `output_config`, and the schema itself sits inside `format.schema`.